**Designing a table schema for local transcripts**

A database for Claude Enterprise local session transcripts from the Compliance API needs per-message columns for `role` (`user` or `assistant`), `model` and `provenance`, plus room for three kinds of block. Prose has `text` and `truncated`. A tool call has `id`, `name`, `input` and `truncated`. A tool's answer has `tool_use_id`, `name`, `is_error`, `truncated` and a nested `content` array of `text` entries. Other block types arrive as a `[<block type> content not shown]` placeholder. In the message's `content` array, the three kinds are typed `text`, `tool_use` and `tool_result`.